Setting up the Windsor.ai for CRM plugin for Claude and reaching a first answer involves steps such as signing in to the Windsor.ai CRM MCP server (MCP stands for Model Context Protocol) and connecting a CRM, or customer relationship management system. The CRM can be HubSpot, Salesforce, Pipedrive, GoHighLevel, Zoho CRM or ActiveCampaign, and any of them can also be reconnected. The skill that the plugin provides for this setup work is `crm-get-started`.